Sealed Safety Data is the Enterprise Frontier Safeguards (EFS, in beta) term for prompts, responses, and model reasoning encrypted in Anthropic's format. Your team can't read it, and that holds even when it is stored in a bucket you own. A Transcript is different: it is a readable copy of a prompt and response, provided so that people on your team can read the exchange.